**I have a desktop tool with no command line at all. Can Claude in the Desktop app's Code tab operate it, and is that sandboxed like its shell commands?**

It can, through a feature called computer use, which lets Claude open your apps, control the screen and work on your machine as you would. It suits tools without a CLI and tasks that only work through a GUI. It is available on macOS and Windows for Pro, Max and Ultra plans, and is in public beta for Team and Enterprise.

It is not like the sandboxed Bash tool. Computer use runs on your real desktop and can access whatever you approve. Claude checks each action and flags potential prompt injection from on-screen content, but the trust boundary is different.